**Q: Surely people at my own company can use my unpublished Sign in with Claude app automatically? My manager wants a demo on her laptop.**

Being a colleague doesn't grant access. A new OAuth app for Sign in with Claude (beta) begins in testing, and until you publish it, it accepts sign-ins only from its test users. You're already on that list if you created the app. Your manager isn't.

To add her, open the app's **Settings** tab in the Claude Console, find **Test users**, enter the email address of her Claude account, click **Add**, and then click **Save changes**. The address must match her account's address exactly, apart from letter case, and the list holds up to 10 people. Anyone missing from it sees a message that the app is in testing.